Someone who wants to hand a coding task to Claude Code in the cloud, instead of running it on their own machine, has four places to begin. A browser works through Claude Code on the web at claude.ai/code. Claude Mobile and Claude Desktop can each launch one too. In a terminal, the way in is this command:

```
claude --cloud
```

Each of these routes opens what Claude Code calls a cloud session.